An escape-room company's booking assistant works until the second request of each chat, which the Claude API rejects. The developer's code replies to anything in the response that has an ID, and since on-demand tool lookup was switched on, one of those IDs starts with `srvtoolu_`.

That ID belongs to the `server_tool_use` block of the tool search tool, which lets a model such as `claude-opus-5-5` find tools in a large catalog. The search runs on Anthropic's servers, so the application has nothing to report back, and a `tool_result` for a `srvtoolu_...` ID causes the request to be rejected. Only the `tool_use` block, Claude's call to a tool it discovered, gets an answer. Run that tool and put the result in a user message:

```json
{
  "role": "user",
  "content": [
    {
      "type": "tool_result",
      "tool_use_id": "toolu_01XYZ789",
      "content": "Pharaoh's Vault is free at 19:00."
    }
  ]
}
```